Blanket administrator access, unencrypted addresses, and a publicly known key are all refused at startup by self-hosted Claude Managed Agents 0.20.0, so look for them before upgrading from 0.17.0 or earlier. Limit `admin` to named groups instead of granting it through `default_role` or a pattern like `*`, knowing that lower roles see only their own creations. Switch any `http://` secret manager address to `https://`, in variables such as `AWS_ENDPOINT_URL` as well, and move an `http://` `issuer_url` to HTTPS. Finally, put a new server API key in place of the sample `<pick-a-strong-server-api-key>`.